**Briefing for finance and IT: seeing Claude Enterprise spend**

**Background.** "A guide to cost visibility and control in Claude," published by Anthropic on August 4, 2026, explains to IT admins how to see and manage what Claude costs. It advises treating cost-per-outcome, and not token consumption, as the primary metric of AI's value. The Claude Enterprise tools below help an organization understand its usage.

**Usage analytics.** Spend is broken down by person, by team, and by model. Data exports closely match invoices, which helps an organization reconcile its usage with a bill.

**The Analytics API.** The same data can be delivered to systems a team already uses. Anthropic names business intelligence tools, finance systems, and internal dashboards as places to connect it, so that Claude spend can be evaluated alongside other costs.

**Analytics chat.** An admin who wants an answer without pulling a full report can ask about the organization's usage in plain language. Anthropic offers two sample questions:

- "Who are our top spenders this month?"
- "Which team's usage grew fastest this quarter?"

**Monitoring members and limits.** Claude Enterprise admins can also automate the review of spend limit increase requests, identify members who are close to their spend limit, and find members whose usage is changing rapidly.

**Choosing among them.** Exports suit checking usage against an invoice, the Analytics API suits putting Claude figures into existing finance and reporting systems, and analytics chat suits a single question about spenders or growth.